**The `url` field in `explicit_url` mode**

`url` tells Anthropic exactly where to download the JWKS, the issuer's public key set, when a Workload Identity Federation issuer on Claude Platform is registered in `explicit_url` mode:

```json
{ "type": "explicit_url", "url": "https://..." }
```

Anthropic never connects to `issuer_url` in this mode. That value serves only as a string to compare with the JWT's `iss` claim. Use this mode if the identity provider has no discovery document, or if discovery is internal-only while the JWKS is publicly reachable.